# What a Compliance API error tells you, and what it leaves open

Several error responses from Anthropic's Compliance API cover more than one situation. This comparison shows how far each can be trusted alone.

| Response | What it establishes | What it does not settle |
| --- | --- | --- |
| 404 `Group not found.` or `Role not found.` | The path's `group_id` or `role_id` matches nothing the key can read | Whether the ID never existed or was deleted; the message omits the ID |
| 404 naming an `org_uuid` | That organization is not readable by this key | Whether it doesn't exist or was unlinked from the parent tree |
| 404 from `GET /v1/compliance/organizations/{organization_id}/settings` | "not found in this organization's hierarchy" | Which of three cases applies: an organization the key doesn't cover, an invalid UUID, or the endpoint not enabled for the parent organization |
| `invalid_request_error` | Little by itself | Whether the status is 400 or 409; only 409 marks a well-formed, authorized request that conflicts with current state |
| 409 "sessions attached to it that this API cannot delete" | A project in the new projects experience was not deleted, and this request removed nothing | Whether the cause is an undeletable session (such as a thread session another user started), a chat connected to the owner's computer, or more than 5,000 sessions |
| Status 429 | The request was refused | Whether a limit was hit; "Server busy reading large transcripts", which the local session messages endpoint might return for a very large session, is no rate limit and no limit on your organization |

The settings 404 is uniform by design, so that it never discloses whether an organization exists. Check the ID against List organizations. If a known-good ID still fails, the endpoint is not enabled, and your Anthropic representative is the contact. For the other organization, role and group 404s, use the matching list endpoint and the Activity Feed. Sessions deleted by an earlier request for a project stay deleted after the sessions 409.